**Q: The vendor behind our remote MCP server says we have to register our own OAuth app with them. How do I tell Claude Desktop on 3P to use it, and do I need to fill in the secret too?**

Choose **Bring your own client** for the server's entry in `managedMcpServers`. Its `oauth.mode` value is `byo`, though you can leave `mode` out. Set `oauth.clientId` to the client ID from your identity provider's app registration:

```json
{
  "name": "vendor-mcp",
  "transport": "http",
  "url": "https://mcp.example.com/mcp",
  "oauth": {
    "clientId": "YOUR_CLIENT_ID"
  }
}
```

The secret is not always needed. Add `clientSecret` and `authorizationServer` (a JSON array of issuer URLs that the sign-in may use) only when the provider also requires the secret.